An entomology club's Discord bot posts a daily Latin question and needs Claude's pick as a single character for its scoreboard. It runs on Claude Opus 4.5, which is deprecated on Anthropic-operated platforms.

Two settings in the Messages API request achieve this. A prefill (an `assistant` message last in `messages`, which Claude continues) stops just before the letter, so the letter comes first. Setting `max_tokens` to `1` ends the output there. With the `ant` CLI:

```bash
ant messages create \
  --model claude-opus-4-5-20251101 \
  --max-tokens 1 \
  --message '{role: user, content: "What is Latin for ant? (A) Apoidea, (B) Rhopalocera, (C) Formicidae"}' \
  --message '{role: assistant, content: "The answer is ("}'
```

The response has `text` `C`, one output token and `stop_reason` `max_tokens`, which is expected because the request ends the response after one token. A longer answer needs a higher `max_tokens`. Only non-retired Claude 4.5 and earlier models accept prefills.